**A pairing session on the Claude API: sources for a gardening assistant**

Priya was building an assistant that answers questions about plant diseases, and she showed Tomás her Python SDK request.

```python
client = anthropic.Anthropic()

response = client.messages.create(
    model="claude-opus-5-6",
    max_tokens=4096,
    messages=[{"role": "user", "content": "What causes black spots on rose leaves?"}],
    tools=[{"type": "web_search_20250305", "name": "web_search", "max_uses": 10}],
)
```

"Gardeners want to know where advice comes from," she said. "Have I picked the right tool?"

Tomás said she had. The web search tool on Claude Platform does two things: it searches the web, and it cites the results. It is a server tool, meaning the API runs it, so her code sends no `tool_result` back for the search call.

Priya asked about users who paste a link to a nursery's article and want it explained.

"That request begins in a different place," he answered. "The rose question arrives with no address, so something has to go looking, and that is web search. A pasted link is already a specific URL, and reading content from specific URLs is what the web fetch tool is for. The starting point separates the two."

She scrolled to her backlog, which listed tools for frost dates, soil lookups, watering schedules and more. Could web search help Claude locate the right one among them?

"No, web search looks at the web," Tomás said. "Claude Platform has a separate tool search tool, and its job is to discover tools and load them on demand. What it finds are tools, not web pages."

Priya kept web search in the request and added two backlog items, one for web fetch and one for tool search.